**Outbound and inbound: two directions of union types in Claude Managed Agents (Go)**

The Go SDK's beta interface for Claude Managed Agents represents "one of several event kinds" with union types. Events that you send and events that you receive use them in opposite ways.

**Outbound: you fill in an `Of...` field.** A user message is built from two nested unions. The `Events` slice holds `BetaManagedAgentsEventParamsUnion{OfUserMessage: &BetaManagedAgentsUserMessageEventParams{...}}`, and the message's `Content` slice holds `BetaManagedAgentsUserMessageEventParamsContentUnion{OfText: &BetaManagedAgentsTextBlockParam{Text: "..."}}`.

**Inbound: you unwrap with `AsAny()`.** `client.Beta.Sessions.Events.StreamEvents` returns a server-sent events stream. Defer `Close()` immediately, advance with `Next()`, fetch the event with `Current()`, and check `Err()` when the loop is over. A type switch on `current.AsAny().(type)` then yields a concrete type from the `anthropic` package. The streaming pattern handles five:

| Concrete type | Field to read |
|---|---|
| `BetaManagedAgentsAgentMessageEvent` | `event.Content`, then `block.Text` on each block |
| `BetaManagedAgentsAgentToolUseEvent` | `event.Name` |
| `BetaManagedAgentsSessionStatusIdleEvent` | `event.StopReason.Type` |
| `BetaManagedAgentsSessionErrorEvent` | `event.Error.Message` |
| `BetaManagedAgentsSessionStatusTerminatedEvent` | none is needed, because the loop ends |

**Where the directions meet.** `EvaluatedPermission` is read from the inbound union directly, ahead of the switch:

```go
current := stream.Current()
paused := current.EvaluatedPermission == anthropic.BetaManagedAgentsAgentEvaluatedPermissionAsk
```

When `paused` is true, a tool call has stopped for the client's decision, and answering it is the client's job. The answer is outbound: the same `BetaManagedAgentsEventParamsUnion` as for a message, this time with `OfUserToolConfirmation` set, passed to `client.Beta.Sessions.Events.Send` for the same `session.ID`. The client then returns to reading the stream.